SEP-2567 is a Final proposal, created on 2026-03-11, that takes the session concept out of the Model Context Protocol (MCP). It makes two deletions: the `Mcp-Session-Id` header goes away, and so does the specification language that described session lifecycle and session-scoped behavior. The result is a protocol that is sessionless at every layer. As a Final SEP, it is preserved as a historical record of the accepted design, so the current MCP specification and its changelog hold the authoritative requirements.